**The Design Plugin: An Overview**

Anthropic's GitHub repository `anthropics/knowledge-work-plugins` includes a Design plugin, a productivity plugin for design work. A plugin in this repository bundles skills, connectors, slash commands and sub-agents for one job function. The Design plugin is primarily designed for Cowork, Anthropic's agentic desktop application, though it also works in Claude Code. It helps in six areas: design critique, design system management, UX writing, accessibility, research synthesis and developer handoff.

The plugin delivers this help through two kinds of component. The first kind is the slash command, an explicit workflow that the user invokes by typing its name. There are six of them: `/critique`, `/design-system`, `/handoff`, `/ux-copy`, `/accessibility` and `/research-synthesis`.

Skills are the second kind. A skill is domain knowledge that Claude uses automatically when it is relevant. The plugin also has six of these: `design-critique`, `design-system-management`, `ux-writing`, `accessibility-review`, `user-research` and `design-handoff`.

None of these twelve components needs an integration in order to work. In standalone use, the person supplies the material directly by describing a design, pasting screenshots or pasting transcripts. The plugin's README uses the word "supercharged" for what happens when MCP connectors, which link Claude to outside tools such as Figma, are connected. With Figma connected, for instance, a design can be pulled in directly, so the user does not have to describe it or take a screenshot.